**The MCP connector's place outside zero data retention**

Claude's MCP connector is a beta Messages API feature that reaches remote Model Context Protocol (MCP) servers through the `mcp_servers` parameter, with no separate MCP client. It is listed as not eligible for zero data retention (ZDR), so a ZDR arrangement does not extend to it. Whatever passes to and from the connected servers is kept under Anthropic's standard data retention policy. That includes the definitions of the servers' tools as well as the results those tools return when executed.